**When did this workspace gain or lose access?**

Yuki manages an analytics team with its own workspace in the company's Anthropic organization. A scheduled job that used to sign in there is now rejected, while the same job works in another team's workspace.

The Claude API's compliance activities feed shows whether the job's federation rule was switched off for her workspace. A federation rule allows tokens from an external OIDC identity provider to authenticate, and two activity types track it per workspace:

- `platform_federation_rule_workspace_added`: the rule was enabled for a workspace. `federation_rule_id` is the rule's tagged ID, and `workspace_id` is the workspace it was enabled for.
- `platform_federation_rule_workspace_removed`: the rule was disabled for a workspace, which `workspace_id` identifies.

```
GET /v1/compliance/activities?activity_types[]=platform_federation_rule_workspace_removed
```

An administrator runs this query for Yuki and looks for her workspace's ID. The `activity_types[]` filter accepts an array of types and cannot be combined with `exclude_activity_types[]`.